Someone building a new MCP (Model Context Protocol) client or server should normally leave out Roots, Sampling and Logging, since all three are deprecated and planned for eventual removal. The case for including one is backward compatibility, such as a new client that has to work with an existing server relying on `sampling/createMessage`. This SHOULD NOT guidance, with its compatibility exception, is part of SEP-2577, the Final proposal created 2026-04-14.